The Small Business plugin, titled "Small Business — Your AI Business Assistant", is made by Anthropic and hosted in the GitHub repository anthropics/knowledge-work-plugins. It gives Claude 44 skills for helping to run a small business. Those skills span finance, sales, marketing, operations and hiring. Alongside them the plugin includes a router that understands plain English, so a request stated in everyday words can be matched to a skill.